The Squarespace plugin for Claude lists three tools for products that already exist in a Squarespace store:

```
squarespace_get_product
squarespace_query_products
squarespace_update_product
```

Their names follow three verbs: get, query and update. They are separate from the plugin's product-creation tools, such as `squarespace_create_physical_product`. The plugin's Claude marketplace listing says that Squarespace sellers can add and update products within a Claude conversation.